**Four mistaken assumptions about events you send to Claude Managed Agents**

**"Acknowledgement needs a separate status call."** The session's event stream already reports it through `processed_at`, the timestamp set when an event finishes processing. In TypeScript, with `onQueued` and `onProcessed` as your own UI callbacks:

```ts
if (event.type === 'user.message') {
  if (event.processed_at == null) onQueued(event.id)
  else onProcessed(event.id, event.processed_at)
}
```

The same field can drive pending-to-acknowledged state for other events that the client sends.

**"Everything I send is first seen with `null`."** That holds for a queued `user.message`, but three types bypass the queue: `user.define_outcome`, `user.custom_tool_result` and `user.tool_result`. They are processed on receipt, and their echo already carries a timestamp. A "sending tool result" spinner that requires a `null` sighting first will spin forever. Clear it whenever the first sighting has `processed_at` populated.

**"There is one prescribed way to match my on-screen message to its event."** An optimistic message, rendered locally before the server responds, has to be paired with the `event.id` that the server assigns, and the method is specific to your application. Clients typically use what `events.send()` returns, or rely on first-in, first-out order.

**"After a reconnect I should run every tool call in the history."** The history returned by `events.list()` can include calls that were already dealt with. Leave alone any call that has a result, along with any call that your own record shows you started. The calls that remain are the ones to answer. Sessions that use async tools have additional reconnection guidance of their own.